Imagine inspecting the request body that a framework sends to Claude Opus 4.5 and finding a `temperature` field that nobody on the team wrote. If the output has to be marked as AI-generated, that field should be removed, as should any `top_p` or `top_k` the framework sets, and the framework's settings need checking too. The same review suits Claude Opus 4.6, Claude Sonnet 4.6, Claude Sonnet 4.5, Claude Haiku 4.5, and Claude Opus 3 (model access on request). On these models, non-default values might cost the output Anthropic's text watermark.